An algorithm switch for a Sign in with Claude (beta) app, made with the **ID token signing algorithm** setting in the Claude Console, takes effect within 2 minutes. Until it does, any ID token might be signed with either ES256 or RS256. The app should accept both if it can, because a library limited to one algorithm might reject a sign-in in that window.